**Q: Is `modelSettings` in Claude Code admin-only? And is effort the only thing it can hold?**

Neither. `modelSettings` is accepted in any settings file: user (`~/.claude/settings.json`), project (`.claude/settings.json`), local (`.claude/settings.local.json`), or the managed settings your organization deploys. It is unset by default.

The value is an object that maps a model name, such as `claude-opus-5-5`, to an object with any of three fields:

- `effortLevel`: `"low"`, `"medium"`, `"high"`, or `"xhigh"`
- `maxEffortLevel`: the highest effort level that model may run at
- `autoCompactWindow`: the model's auto-compact window, given as a token count of `100000` or more or as `"auto"`, which requires Claude Code v2.1.288 or later

An entry can include just one of these fields.